`extract_text_with_ocr(pdf_path)` is a Python function in the PDF skill's REFERENCE.md, part of the research-agent demo in anthropics/claude-agent-sdk-demos. It calls `convert_from_path(pdf_path)` to convert the PDF to images, then loops over them and runs `pytesseract.image_to_string(image)` on each. Every result is appended to one string, which the function returns. OCR in the name stands for optical character recognition.

```python
import pytesseract
from pdf2image import convert_from_path

def extract_text_with_ocr(pdf_path):
    images = convert_from_path(pdf_path)
    text = ""
    for i, image in enumerate(images):
        text += pytesseract.image_to_string(image)
    return text
```